**How do I identify the replacement key in the bucket's default encryption?**

*Enterprise Frontier Safeguards customer-owned storage on Amazon S3, self-built IAM roles. I'm at the point of switching default encryption to the new KMS key. How should it be named, and will any key do?*

Name it by its key ARN. Not just any key qualifies: the replacement has to satisfy the same requirements as a key for a bucket you create with your own tooling. Those are listed in the **Your own tooling** tab of "Create your bucket and its KMS key".

This is the fourth step of the key change in Enterprise Frontier Safeguards (beta) on Claude Platform. By then you have deleted the External Storage and updated the roles and key policy. Afterward, register the bucket again and activate it.